`/employment-legal:investigation-add` is a skill in the Employment Counsel plugin, also called employment-legal, which lives in Anthropic's GitHub repository anthropics/claude-for-legal. The skill adds data to an open investigation log. The kinds of data it names are documents, interview notes and observations. The plugin as a whole covers in-house employment law workflows, and it treats every output as a draft for attorney review rather than a legal conclusion.